A retired schoolteacher has free mornings now and wants to spend some of them helping a charity, and she also has a little money set aside to give. Her worry is choosing an organization that turns out not to be what it claims. She already uses Claude and wonders whether it can be connected to a list of checked organizations.

The Benevity plugin addresses this need. It is listed on the Claude marketplace at claude.com/marketplace/plugins/benevity with the description "Find and engage with verified nonprofits." It covers both of her goals, because it lets users search for trusted causes to donate to or to volunteer with. To get it, she opens the Benevity listing and selects "Add to Claude," which opens in a new tab.